**Q: I abstract registry data for a lung clinic and didn't set ranges in my schema. What limits will clinical-note-extract apply to spirometry numbers and labs like eGFR or HbA1c?**

A: With no `range` in the schema, the clinical-note-extract skill from Anthropic's anthropics/healthcare repository falls back to its default plausibility ranges. FEV1 % predicted, FVC % predicted and DLCO % predicted each share the range 5–150%. For eGFR the range is 1–200 mL/min/1.73m², and for HbA1c it is 3–20%. The skill describes these as sanity bounds rather than normal ranges. A number outside them is almost certainly a unit or transcription error, and it should be flagged, not dropped from the record.